# Questions and answers: model warnings in Claude Code

**When does Claude Code warn about a retiring model?**
It warns in two situations: the Claude Code version you run lists a retirement date for the requested model ID on your provider, or it remaps that model to a newer one.

**Where does that warning appear?**
An interactive session presents it as a notice at startup. Non-interactive mode, started with the `-p` flag, writes it to stderr from v2.1.182 onward when the output format is the default text format.

**How does a program using structured output find the model that really ran?**
Under `--output-format json` or `--output-format stream-json`, look in the result message, whose `modelUsage` field gives the actual model.

**What do the "did you mean" messages indicate?**
There are two wordings:

```text
⚠ Model "<model>" isn't recognized · did you mean "<suggestion>"?
Claude Code doesn't recognize the model "<model>". Did you mean "<suggestion>"?
```

Both say that the model ID you set is unknown to Claude Code and that it nearly spells a model name or alias that Claude Code knows. On the Anthropic API, you can see such a suggestion when the value doesn't start with `claude-`.

**How should I fix a real typo?**
Replace the value with the suggestion in the place you set it, such as the `--model` flag, the `ANTHROPIC_MODEL` variable, or the `model` field in a settings file.

**What if I meant to use that ID?**
Keep it. Claude Code sends the ID exactly as you wrote it. The one follow-up concerns the context window: if the size Claude Code assumes for that ID is wrong, correct it.